**An empty lesson plan and a failed continuation**

A lesson-plan generator for teachers occasionally crashes while reading the first item of `content`, and once in a while a long call ends in an error with nothing to continue from. The app uses Resumable Messages, the Claude API beta feature for resuming paused turns with a token, and lets the SDK resume automatically.

Both outcomes have defined handling under automatic resuming. When a turn reaches the limit that the developer set, or has no token, the SDK returns the turn as it stands. An incomplete block, one that Claude hadn't finished, is placed in `incomplete_content`, and `content` can be empty. The app should check for an empty `content` before indexing into it, and look in `incomplete_content` for the unfinished block.

The error case is different. If a resuming request fails, the call returns that error and no token. The app has to start the turn again.